Some Model Context Protocol (MCP) messages go out with no reply expected. Under the 2026-07-28 schema, such a message has a string `method`, the version marker `jsonrpc: "2.0"`, and optionally `params`, but it lacks the `id` that a `JSONRPCRequest` must have. A message with a `method` and without an `id` therefore matches the type called `JSONRPCNotification`.

```typescript
// No id field, unlike JSONRPCRequest
interface JSONRPCNotification {
  method: string;
  params?: { [key: string]: any };
  jsonrpc: "2.0";
}
```